**`DocumentTextLimitExceededErrorDetails` (Claude Messages API)**

`DocumentTextLimitExceededErrorDetails` is one of the error details objects defined for the Claude Messages API. The API reference lists a single field for it, `error_code`, and fixes that field to the string `"document_text_limit_exceeded"`. Written as JSON, the object looks like this:

```json
{ "error_code": "document_text_limit_exceeded" }
```